**Q: I came across `inference_data_privacy` in the Claude API's Workspace creation options. What is it for, and can I pass null if I don't care about it?**

In Create Workspace (`POST /v1/organizations/workspaces`, beta organization API), `inference_data_privacy` controls where the Workspace's retained inference data and transcript copies go and whether Anthropic's human review applies. It has three sub-fields: `human_review`, `safeguards_storage` and `transcripts_storage`. Using it requires `efs-2026-10-01` in the `anthropic-beta` header.

Don't pass null. The parameter can't be null, and neither can any of the three sub-fields. Omit whatever you don't want to set.

```json
{
  "name": "Analytics",
  "inference_data_privacy": {
    "human_review": { "type": "enabled" },
    "transcripts_storage": { "type": "internal" }
  }
}
```

Setting these values takes an OAuth token or an API key that belongs to a user or a service account.